**Q: Databricks Genie connector: how many tools, and what are they called?**

Five. The Databricks Genie connector on the Claude marketplace, which exposes Genie as an analytics tool over MCP (the Model Context Protocol), provides these:

```
genie_ask
genie_poll_response
genie_get_query_result
genie_cancel_response
view_ask
```

Two of them, `genie_ask` and `view_ask`, are for asking Genie a question. Responses are retrieved with `genie_poll_response`, and `genie_get_query_result` fetches full query datasets if they are needed. The remaining tool, `genie_cancel_response`, appears in the listing's tool list without a description. Note that `view_ask` is the only name of the five without the `genie_` prefix.